Counts of members to be added, removed or modified, together with the age of the directory data, are shown to a Claude Enterprise admin before a SCIM sync changes anything. The admin console displays them unprompted during a manual resync or when a mapping change is saved. This step is the sync preview, and it should be reviewed before confirming. Surprising figures, such as removals well above the number of real departures, call for cancelling and inspecting the identity provider directory and the group mappings.